Claude Tag's Agent Proxy decides whether a request may proceed by looking at Bundles, which hold domain entries (allow and block rules) and credentials. In an environment that Anthropic hosts, it examines them by where they are attached: first the Slack channel, second the channel's workspace, third your Slack defaults, and fourth anything wider, such as your organization. The search ends at the earliest level where a domain entry or a Bundle credential fits the request, and that level settles the outcome. The Claude Tag API for managing these entries is in beta and limited to Claude Enterprise organizations.